Incremental row writing is the practice, in a Claude app eval runner, of saving a case's result to disk at the moment that case completes. The alternative, collecting everything and writing a single batch when the run ends, puts all finished work at risk: a crash in the middle of the run would discard cases that had already been run and graded.